A banner titled "Choose what happens to your personal data" appeared at the top of Claude Desktop for Bongani Nwosu, a field geologist who spends weeks on site. He knows his name was never entered in the company's login system, and he plans to deal with it whenever he is back in the office.

Waiting is risky. His employer has claimed its email domain for Claude Enterprise, so his personal account on that domain will close, and the claim carries a deadline at least 30 days from when the admin started it. Because he is not in the company's identity provider (IdP), the directory behind single sign-on, he would be unable to enter the Enterprise workspace after migration. He should contact his IT admin now and make sure he is added to the IdP before the deadline arrives.